**Q: I administer a Claude Enterprise org. Do we lose any Claude Code functionality under zero data retention, and where do I ask for it?**

Yes, some features are disabled under ZDR for Claude Code on Claude Enterprise, the zero data retention (ZDR) offering that Anthropic enables per organization. The disabled features and the way to request enablement are both covered at https://code.claude.com/docs/en/zero-data-retention.

That page fits your situation because it applies to Claude Enterprise organizations only. It does not describe the Legacy ZDR arrangement for the Claude API. If another group at your company runs Claude Code on pay-as-you-go API keys from a Commercial organization under Legacy ZDR, that group should not treat the page as a description of its arrangement.